Claude Code adds attribution to the commits and pull requests it creates, and each piece can be adjusted. Dropping the claude.ai session link from cloud and Remote Control commits is handled by `attribution.sessionUrl`. Rewording or hiding the line in a pull request description is `attribution.pr`, and the same choice for the commit trailer is `attribution.commit`. These belong to the `attribution` setting, valid in user, project, local and organization-managed settings.